A cycling club's results site keeps race times in `data.csv`. Until now the developer has read the rows into a string and glued them into the message sent to the agent, which gets clumsy as the season goes on.

For a Claude Managed Agents session, the spreadsheet can be uploaded as a file. The PHP SDK's call is `$client->files->upload()`. It takes a `FileParam`, imported from `Anthropic\Core\FileParam` and built from an open file handle with `fromResource()` plus a content type.

```php
use Anthropic\Core\FileParam;

$csvPath = 'data.csv';
$file = $client->files->upload(
    file: FileParam::fromResource(fopen($csvPath, 'r'), contentType: 'text/csv'),
);
echo "File ID: {$file->id}\n";
```

The returned object's `$file->id` is the file ID. Keep it, because the next step is to mount the file in a session, and that step refers to the upload by this ID.